**There's odd text at the end of a tool result in my Compliance API transcript: `…[truncated; pass tool_result_max_bytes=-1 for the server max]`. Did the tool print that?**

The endpoint added it. On the local session messages endpoint for Claude Enterprise, `tool_result_max_bytes` and `tool_use_input_max_bytes` cap tool blocks, at 10,000 bytes by default. A string cut off by either cap is cut on a character boundary and gets an in-band suffix like that one, and its block carries `"truncated": true`.

The effect matters most for `tool_use` blocks, whose `input` is a JSON-encoded string: once truncated, it is no longer valid JSON. Parse inputs only from blocks where `truncated` is `false`, or raise the cap (`-1` is the server maximum) and refetch.